**Planning ahead for Claude Opus 5.6 and Claude Sonnet 5.6: what rules apply to stored thinking blocks?**

Two rules apply to both models, though neither has been directly observed yet, so test them yourself. First, the preserved-thinking prefix check, which verifies that the conversation before a replayed thinking block is unchanged, runs on every account, as it does for Claude Fable 5.2 and Claude Mythos 5.2. Second, blocks produced by Claude Opus 5.6 or Claude Sonnet 5.6 work only in the account that created them or in one linked to it. In practice, keep earlier messages unedited when you replay a conversation, and resume it from the original account or a linked one if you want the reasoning used.